**Claude Enterprise: user is in two pooled groups. Which pool gets charged?**

The largest one is used first. A pooled group budget is a shared monthly amount that all members of a group draw from, and when a member belongs to more than one pooled group, Claude Enterprise starts with the biggest pool. If you want a different order, for example so that a project group's pool is drawn down before a bigger department pool, an admin can set a custom order under Pooled budget priority. The member's requests also count against their own monthly limit.